The same-proven-domain exemption lets a live Sign in with Claude app (beta) register another redirect URI, the address the browser returns to after sign-in, with no review. It applies when the new URI is under the proven domain of either the app's homepage or a redirect URI that's already registered. Proof is still a condition: the homepage must be on a proven domain, and so must the new URI. Since proof extends to subdomains, a new subdomain of that domain qualifies.